# Questions and Answers: Creating and Inspecting a LlamaIndex ReActAgent with Claude

These answers apply to Python and follow the Claude Cookbook's "ReAct agent" tutorial of March 2024. `ReActAgent` is the LlamaIndex agent class that reasons step by step and calls tools.

**How do I make Claude the agent's LLM?**
Import LlamaIndex's `Anthropic` class and give it a model ID. The ID below picks Claude Opus 5.5.

```python
from llama_index.llms.anthropic import Anthropic

llm = Anthropic(model="claude-opus-5-5")
```

**Which call builds the agent?**
`ReActAgent.from_tools` takes a list of tools plus the LLM. In this example `multiply_tool` and `add_tool` are calculator functions already wrapped with `FunctionTool.from_defaults`.

```python
from llama_index.core.agent import ReActAgent

agent = ReActAgent.from_tools([multiply_tool, add_tool], llm=llm, verbose=True)
```

**How do I ask it something, and where is the answer?**
Send the question through `agent.chat`. The returned object keeps the final answer text in its `response` attribute.

```python
response = agent.chat("What is 20+(2*4)? Calculate step by step ")
print(response.response)
```

**Can I read the prompts that it uses to choose tools?**
Yes. `agent.get_prompts()` returns a dictionary, and each value exposes its text through `.template`.

```python
prompt_dict = agent.get_prompts()
for k, v in prompt_dict.items():
    print(f"Prompt: {k}\n\nValue: {v.template}")
```

**What will that print?**
The system prompt is listed under `agent_worker:system_prompt`. Because it is a template, the tool details appear as placeholders: `{tool_desc}` follows the line "You have access to the following tools:", and `{tool_names}` sits in the line describing the Action.